If every new Claude Managed Agents session in the anthropics/claude-quickstarts NVIDIA OpenShell demo should be allowed a host, the rule belongs in `policy.yaml`. Editing a live sandbox will not do it, since that kind of edit applies to one sandbox only, although it does survive the sandbox's stop and start. A running sandbox picks it up in roughly ten seconds, and `--wait` holds the shell until then but times out when the sandbox is stopped. Those are the timing and scope rules of `openshell policy update`.